Chen wants a first look at modernizing the repository his team commits to every day, and he doesn't want to leave unexpected changes for his colleagues.

The first steps of the Code Modernization plugin for Claude Code suit that. Its README states that `preflight` and `assess` change no source file:

```
/code-modernization:modernize-preflight <name> --source <path to your code>
```

There is one side effect to expect. Preflight's smoke test compiles one file and, where there is a build system, restores and builds one small project. That writes build output wherever the build normally puts it, so new build artifacts may appear in the usual locations even though the code is untouched. The plugin's own results go to `analysis/<name>/`, including the shareable `REPORT.html`.